An investment firm deciding where to begin with Claude should look at where its people spend their hours, according to Anthropic. Firms of different kinds also have processes that other kinds lack, so part of the advice has to be given strategy by strategy. Anthropic sets out that firm-specific part in its guide "The AI Investment Firm," on the page titled "Key implementations by strategy." Guidance that holds for all kinds of firm appears separately, in the guide's team pages.